Later desktop actions usually rest on earlier ones. When a Claude API response asks for a `left_click` at `[640, 60]` and then a `type` of "pictures of cats", the text goes wherever that click put the focus. For this reason an application using `computer_toolset_20260801` follows the `content` order and abandons the remaining blocks as soon as one fails, while still returning a `tool_result` for every block it skipped. This in-order, halt-on-failure handling applies to any batch action, the name for a response with multiple computer use calls.